**Q: We don't use federation for Google. Our Claude Tag connector uses a service account key, so the signed URL and Go module problems don't affect us, correct?**

They can still affect you. In Claude Tag, the limits on Cloud Storage signed URLs and Go modules also apply to a connector with a Google service account key when its **Allowed websites** cover Cloud Storage, as `*.googleapis.com` does. Under those limits, Google checks the identity's access instead of a signed URL's signature, and Go can fail to download large modules because its default module proxy redirects to a signed URL on `storage.googleapis.com`. If Claude doesn't need that connector for Cloud Storage, replace the broad entry with the Google API hosts that it does need.